Mode `0700` is the permission setting for the `credentials` directory where an agent's sandbox keeps a Linked billing customer's OAuth access token (Claude Platform OAuth, beta). Code inside the sandbox, running as the agent's user, writes each refreshed token there. The token reaches that code from your back end over a channel you build yourself. In Python, with `config_dir` as a `pathlib.Path`, the directory is created like this:

```python
credentials_dir = config_dir / "credentials"
credentials_dir.mkdir(mode=0o700, parents=True, exist_ok=True)
```